When a prompt is sent to Claude on Amazon Bedrock, the reply is built one small chunk of text, or token, at a time. First the input is split into such chunks, next the possible following tokens are each assigned a likelihood, and finally one of them is chosen according to those likelihoods. This continues for every token until the answer is finished. The three steps are named tokenization, prediction and sampling, in that order.